**Moving a chat prompt to Claude Fable 5.1: check the markup instructions**

Headers, lists and quotation marks show up less readily in Claude Fable 5.1's chat replies, and bold is used less too. That reverses the pattern of earlier models, whose excess of bullets and bold led developers to add lines such as "avoid bullet points". When moving a prompt to Claude Fable 5.1, either take those lines out or substitute guidance on the cases where a given format fits. The lines to look for are the prompt's anti-formatting language.